Priya, a financial analyst, starts a job with Claude in her web browser at the office: it involves working through several spreadsheet files. She has to leave for a train and wonders whether she can check the result on her phone.

With Unified Claude on her company's Team plan, she can. Unified Claude combines chat and Claude Cowork in one conversation. When a task needs to run code or work with files, Claude continues that same conversation in the cloud and returns the finished work. Because the work happens in the cloud, a task begun on the web can be picked up on desktop or mobile. Priya opens the conversation on her phone during the ride, or on her desktop later, and finds it there. This depends on her organization having the "Chat and Cowork unified" setting turned on.